**`marketplace.json` and its effect on Plugins API metadata**

`marketplace.json` is the file that lists a marketplace's plugins. For a plugin synchronized from Git, its entry there sets `name` and can also set `displayName`, `description`, and `version`, so the Claude Enterprise Plugins API may return values that differ from the plugin's own `plugin.json`. `description` has a further source: it can be the full description of one of the plugin's skills rather than the manifest's. In that case it can exceed the 500 characters an uploaded manifest allows.